`has_attachments` is the Xero field that shows whether a bill or invoice has a file attached, since Xero keeps attachments on the document itself. According to the month-end-prep skill in Anthropic's Small Business plugin, the field comes back only when `include_line_items=true` is passed to `get_bills` and `get_invoices`. Without that parameter the field is absent, and every document appears to have no receipt.